# Can your organization use Claude Ship? A decision guide

Claude Ship is a set of three agents that help get GitHub pull requests ready to merge. Code Review looks for issues such as logic errors and security vulnerabilities, PR Steward works on review feedback and failing checks, and Claude Approvals checks pull requests against an approval policy that you write. Work through these questions before you plan a rollout.

**Which plan is the organization on?** Claude Ship is offered to organizations on the Team plan or the Enterprise plan.

**Does the organization use any of three excluding configurations?** None of the agents are available if any one of these applies:

- Zero Data Retention is enabled.
- The HIPAA configuration is applied.
- The organization uses customer-managed encryption keys.

Passing this check doesn't settle the question for Claude Approvals, which has more availability limits than the other two agents. Check those limits separately if you want approval policies.

**How much does release stage matter to your team?** The agents are at different stages:

| Agent | Release stage |
| --- | --- |
| Code Review | Generally available |
| PR Steward | Public beta |
| Claude Approvals | Public beta |

A team that adopts only generally available features would use Code Review alone. Code Review is also the first agent in the recommended setup order, followed by PR Steward and then Claude Approvals, turned on one at a time in one repository.

**Could promotional credits apply?** Promotional Claude Ship credits exist for eligible Enterprise organizations, which can claim them. Being on the Enterprise plan doesn't by itself establish eligibility. The [credit terms](https://support.claude.com/en/articles/17603594-free-code-review-promotional-credits-for-claude-enterprise) state who qualifies, how much the credit is, and which dates apply.